Taking a workspace off an OpenTelemetry destination's workspace list in the Claude API is done one workspace per request. Send DELETE to the path that ends in the workspace's ID, nested under the telemetry destination's ID:

```
DELETE /v1/organizations/telemetry_destinations/{destination_id}/workspaces/{workspace_id}
```

Adding a workspace uses the same path with POST instead. The DELETE form is the Organization endpoint titled Remove a Telemetry Destination Workspace.